**Which tokens should I list in my ticket to our admin after shutting down one cluster of a Claude Enterprise MCP tunnel?**

List the departing install's own connect token, plus any setup token that it was given. The request goes to an Owner (the Owner or Primary Owner role), who locates the tokens by name on the tunnel's page and revokes them. There is an exception for sharing: when another install uses the same connect token, leave it off the ticket and keep it for now. After the last removal step, which is deleting the departing install's credentials, replace the connect token on the install that shares it. Giving each install a separate connect token avoids this, because revoking one keeps the others connected.